A Claude Managed Agents handler that sees `"end_turn"` and assumes the turn completed without a refusal can be wrong. That value can appear in `stop_reason.type` on `session.status_idle`, the event sent when the session goes idle, for a turn that a safety classifier stopped. The second place to look is `stop_details.type`, where `"refusal"` also marks the turn as refused. The behavior belongs to streaming refusals in Managed Agents, a beta on the Claude API and Claude Platform on AWS.